**Requesting the operation logs report in Zoom Video SDK**

When an integration needs the operation logs report from the Zoom Video SDK API, the spelling of the path deserves attention. Although `/videosdk/report/cloud_recording` and `/videosdk/report/webhook_logs` separate their words with underscores, this path joins its two words directly:

```
GET https://api.zoom.us/v2/videosdk/report/operationlogs
```

The Video SDK reference in the partner-built Zoom plugin (anthropics/knowledge-work-plugins) describes the call as "Get operation logs report" and records its operation ID as `vsdkReportOperationLogs`.